A completeness check at a wind-farm operator compares two numbers for a Claude Enterprise project: the cloud sessions it downloaded and the project's own count. The developer plans to treat them as proof that every related session was captured.

That conclusion doesn't follow. In the new projects experience, one of a project's sessions can start a session for a user. On the Compliance API remote session list (`GET /v1/compliance/apps/sessions/remote`), the `project_ids[]` filter does not return sessions started that way. The project's `chats_count` field leaves them out too. Threads on a user's machine are the exception.

Because both figures omit the same sessions, neither can reveal the omission in the other. The operator's report should describe its scope as the sessions that the filter returns, and state that sessions started for a user by a project session fall outside it.